**How do I tie a batch of discovered tools back to the search that produced them? Building a trace viewer for Claude API runs.**

Join on `tool_use_id`. The `tool_search_tool_result` block, which carries the outcome of a tool search, holds the `srvtoolu_...` ID of the search call it answers:

```json
{
  "type": "tool_search_tool_result",
  "tool_use_id": "srvtoolu_01ABC123",
  "content": {
    "type": "tool_search_tool_search_result",
    "tool_references": [{ "type": "tool_reference", "tool_name": "get_weather" }]
  }
}
```

Match that ID to the `id` of the `server_tool_use` block. For the tools themselves, note that `content` is an object, of type `tool_search_tool_search_result`. Its `tool_references` array lists `tool_reference` objects, and each names a discovered tool in `tool_name`. Read the block for your viewer, but leave it unmodified in the message history that you send back.